**Aren't "Amazon Bedrock" and "Amazon Bedrock (bedrock-runtime)" interchangeable for Resumable Messages? I assumed they'd support identical Claude models.**

Their lists overlap but aren't identical. Resumable Messages, the beta feature that continues a paused assistant turn with a resumption token, has a separate model list for each offering:

| Model | Amazon Bedrock | Amazon Bedrock (bedrock-runtime) |
| --- | --- | --- |
| Claude Fable 5.2 | Not listed | Listed |
| Claude Mythos 5.2 | Not listed | Listed |
| Claude Mythos 5 | Listed | Not listed |
| Claude Opus 5.6 | Not listed | Not listed |
| Claude Sonnet 5.6 | Not listed | Not listed |

So Claude Fable 5.2 or Claude Mythos 5.2 points you to bedrock-runtime, while Claude Mythos 5 points to Amazon Bedrock. Neither one covers Claude Opus 5.6 or Claude Sonnet 5.6 for this feature.